**`inferenceCredentialHelperArgs`**

`inferenceCredentialHelperArgs` is a setting for third-party (3P) deployments of Claude Desktop, added in v2.110.0 on 2026-09-15. It holds a list of arguments that the app passes, in order, to the `inferenceCredentialHelper` script. The purpose was to let one installed script serve several environments. When the setting is unset, the script runs with no arguments, as it did before the release.